**Read, update, read back: adding approval to an agent that already exists**

To add human approval to an agent already defined in the Claude Managed Agents beta on Amazon Bedrock, begin by reading its current definition. Update the toolset, plus every per-tool entry showing a different policy, while resending the rest of the agent's tools, because an update replaces them. Then fetch the agent once more and inspect the saved entries. An entry that still displays a different policy calls for another update aimed at that entry. The entries sit in the toolset's `configs`, and the permission policy sent in both updates is `always_ask`:

```json
{"type": "always_ask"}
```